# Worked example: tracing a nightly Claude Code job

A team schedules this command on a CI runner that captures stderr. It uses `claude -p`, Claude Code's non-interactive mode, on v2.1.302, outside any self-hosted environment, and nothing sets a permission mode.

```bash
claude -p "Run the test suite and summarize the failures" \
  --allowedTools "Bash,Read" --mcp-config "$MCP_CONFIG" \
  --output-format stream-json --verbose --include-partial-messages
```

**Startup.** One MCP entry is invalid and gets skipped. An engineer running the command in a terminal would see something like `Warning: 1 MCP server skipped due to invalid config:` and the reason on stderr. Because the runner captures stderr, Claude Code prints nothing, and the entry shows up only under `mcp_server_errors` in the `system/init` metadata event.

**Waiting.** A second server is slow to start. Since `--mcp-config` accompanies `-p`, Claude Code delays the first turn for up to `MCP_TIMEOUT`, 30 seconds by default. This wait needs v2.1.221 or later. A remote server with a cached tool list would skip it and report `pending`, and a self-hosted environment would wait a shorter time.

**Running tests.** `--allowedTools` lists tools Claude can use with no permission prompt. With `Bash` listed, most shell commands run without asking. Had the job used auto mode or plan mode, a classifier model could review them first.

**An unlisted tool.** Calls to tools outside the list still run when they need no approval. If one does need approval, the mode decides. From v2.1.302, this run starts in Manual mode, so the call is denied: the job has neither a `PermissionRequest` hook nor a `--permission-prompt-tool` to approve it.